**Do old tool names like `Task` and `KillShell` still work?**

*I have saved configs from a while back and figured I'd have to reject those names now that the tools are called something else.*

There's no need to reject them. Permission rules, hook matchers, and the `tools` and `disallowedTools` options still accept earlier tool names. The TypeScript Agent SDK lists them in `LEGACY_TOOL_NAME_ALIASES`, a `Readonly<Record<string, string>>` in which each key is an earlier name and each value is the current one. `Task` maps to `Agent`, while `KillShell` and `KillBash` both map to `TaskStop`. The constant is alpha and needs Agent SDK v0.3.301 or later.

```typescript
import { LEGACY_TOOL_NAME_ALIASES } from "@anthropic-ai/claude-agent-sdk";

LEGACY_TOOL_NAME_ALIASES["KillBash"]; // "TaskStop"
```